The events team at a museum is planning a spring exhibition. Their lead wants one focused place to talk about that single topic, where she can put questions to her coworkers and to an AI in the same conversation.

Otter, an AI Meeting Assistant that combines Claude with its own proprietary models, has a feature for this. Otter offers AI-powered Chat, and that includes Channel Chat. As Anthropic's case study on Otter describes it, Channel Chat enables teams to engage in targeted, topic-specific discussions with both colleagues and AI. Both kinds of participant take part, and the discussion stays on one subject. The case study presents Chat as the way Otter enhances collaboration and says Channel Chat keeps communication focused.